**Comparison: three readers and one checker in Claude for Financial Advisors**

Claude for Financial Advisors, a plugin for Claude Cowork, includes several narrowly scoped components that handle data. Three of them read one input each and return it in a set form. A fourth checks data before figures are computed from it.

| Component | What it works on | What it returns or does |
|---|---|---|
| source-extract | One system's data for one already-identified household | A filled field schema |
| statement-extract | One account statement, export, or screenshot | The accounts and holdings as a normalized record |
| research-read | One connected research platform, meaning an asset manager's published research (for example Capital Group) | Each topic's findings as finished entries |
| holdings-sanity | One household's holdings and performance data | Runs seven data-sanity checks |

The three readers differ in their conditions. The household must already be identified before source-extract is used. A skill that needs several systems read at once, such as email, CRM and portfolio, dispatches source-extract once per source.

For statement-extract, the notable rule concerns gaps: every field that it cannot read is marked rather than guessed.

The subjects that research-read searches for come from elsewhere. A skill hands it the topics, and it searches the connected platform for them.

What sets holdings-sanity apart is timing. Its seven checks, which include temporal, magnitude, aggregation, reconciliation and completeness checks, run before any drift or tax figure is computed from the household's data.